Rafael freelances for several clients and keeps a few Claude API keys with similar names. After turning one of them back on, he wants to be sure it matches the key stored in a client's deployment settings.

The response from the Claude API's Enable API Key endpoint, `POST /v1/organizations/api_keys/{api_key_id}/enable`, gives him something to compare. The returned `APIKey` object includes a field named `partial_key_hint`, which in the example response shows the key in shortened form:

```json
"partial_key_hint": "sk-ant-api03-R2D...igAA"
```

The example value has a leading portion, an ellipsis and four trailing characters. Rafael can hold those visible characters against the key in the deployment and check the `name` field as well, which reads `"Developer Key"` in the same example. The endpoint applies to disabled keys; archived and expired ones can't be turned back on.